Every client of a small consultancy that builds scheduling tools for landscaping firms hosts things differently. One has a Kubernetes cluster with Helm, another applies manifests by hand, and a third owns a single Linux box. The consultant needs to know which of them can link Claude to the scheduler with what they already run.

All three can set up the MCP tunnel stack for Claude Enterprise. The Set up with Helm page covers Helm, Argo CD, `kubectl apply` and Kustomize. The Set up with Docker Compose page covers deployment on a Linux host.

The method affects certificates. Deploying with `kubectl apply` or Kustomize requires your own server certificate, meaning that the client creates the certificate authority (CA), an Owner adds it in claude.ai, and the client issues and renews the server certificate. A new install follows its setup page from the start.